Placing an uploaded PDF next to a text prompt means putting two blocks in one `MessageParam::user([...])` array in the Anthropic Rust SDK. The prompt is written as `ContentBlockParam::text(...)`. The PDF, held in the Files API and known by `file.id`, becomes a neighboring block when the borrowed ID goes through `DocumentBlockParam::from_file_id` and the result is converted with `.into()`. Import both types from `anthropic::types::messages`.

```rust
use anthropic::types::messages::{ContentBlockParam, DocumentBlockParam};

let question = MessageParam::user([
    DocumentBlockParam::from_file_id(&file.id).into(),
    ContentBlockParam::text("Summarize this report."),
]);
```